A help desk technician gets the same ticket from six accountants: the Claude window opens, the company's settings have clearly loaded, yet no chat, task, or Code session will start. Her first instinct is to redeploy the configuration profile.

The pattern points elsewhere. Claude Desktop on third-party (3P) runs chats, tasks, and Code sessions through a signed binary called the agent helper. Binary-authorization or EDR (endpoint detection and response) software with path-based deny rules may stop that helper from launching. Santa, CrowdStrike Falcon, and Microsoft Defender ASR are examples of such software. When the helper is blocked, the app opens normally and reads the managed configuration, but the work fails to start.

She should ask the security team to allowlist the helper by signing identity. A failed download can also stop chats, tasks, and Code sessions from starting, so that deserves a check too.